**Hand edits to `.env` during a Docker Compose upgrade**

`.env` is where the database and volume names are recorded for a Docker Compose deployment of self-hosted Claude Managed Agents. During an upgrade, the script `keep-names.sh` records those names, and you normally leave that job to it. Typing them in yourself is risky: a file that gained only `CMA_PG_USER`, or that holds an incorrect volume name, brings the stack up on an empty database. One exception exists. When the script fails and its error message asks for names, add them to the old `.env`.